**Q: How does metric selection differ between software and industrial companies in the comps-analysis skill?**

Anthropic's comps-analysis skill, in the market-researcher plugin of the financial-services repository, sorts metrics for each industry into must-have, optional and skip. For Software/SaaS, the must-haves are Revenue Growth, Gross Margin and Rule of 40 (growth % plus margin %). ARR (annual recurring revenue), Net Dollar Retention and CAC (customer acquisition cost) Payback are optional, and Asset Turnover and inventory metrics are skipped. Manufacturing/Industrials comps must have EBITDA Margin, Asset Turnover and CapEx/Revenue. ROA (return on assets), Inventory Turns and Backlog are optional there, and Rule of 40 and SaaS metrics are skipped. Asset Turnover is therefore required for industrials and dropped for software, and Rule of 40 is the reverse.